A teaching assistant runs a lab in which students point an agent at deliberately buggy C code. It should read the program and save a report, with no shell commands involved. The threat-modeling agent in the Claude Cookbook vulnerability detection recipe (April 22, 2026, Python Claude Agent SDK, `claude-opus-4-7`) has that tool setup:

```python
tm_options = ClaudeAgentOptions(
    model="claude-opus-4-7",
    cwd=str(TARGET_DIR),
    allowed_tools=["Read", "Write", "Edit"],
    disallowed_tools=["Bash"],
    permission_mode="acceptEdits",
)
```

`TARGET_DIR` is the folder holding the lab code. `Read`, `Write` and `Edit`, together with `permission_mode="acceptEdits"`, let the agent read the program and write `THREAT_MODEL.md`. `disallowed_tools=["Bash"]` blocks the shell tool. The recipe also appends an engagement context to the Claude Code preset system prompt, omitted above, which describes the target as read-only source with no execution. Its bundled `canary.c` has planted bugs, so students need no production code.